Reviewing a teammate's code for a 3D printer troubleshooting chat, a Go engineer sees the same field name on the outgoing request and on the reply, and wonders whether one of them is a leftover.

Both belong there. The chat sends manual excerpts to Claude Opus 5.6 (`"claude-opus-5-6"`) through the Claude API as `search_result` blocks, which carry text the application retrieved itself. The Anthropic Go SDK has two separate fields called `Citations` for this. On the request, `SearchResultBlockParam.Citations` is the setting that enables citations:

```go
excerpt := anthropic.ContentBlockParamUnion{OfSearchResult: &anthropic.SearchResultBlockParam{
    Source:    "https://printers.example.com/manual/bed-leveling",
    Title:     "Bed leveling",
    Content:   []anthropic.TextBlockParam{{Text: "Level the bed after it has warmed up."}},
    Citations: anthropic.CitationsConfigParam{Enabled: anthropic.Bool(true)},
}}
```

On the response, each `TextBlock`'s `Citations` holds the cited text:

```go
for _, block := range response.Content {
    switch variant := block.AsAny().(type) {
    case anthropic.TextBlock:
        fmt.Println(variant.Text, variant.Citations)
    }
}
```

The first field is written by the developer, and the second is read from the API's reply.